**I'm fairly new to Claude Code in VS Code. I set up a loop and a scheduled prompt earlier, and now I can't remember what's still pending. Where can I see them and cancel one?**

Open the agent map by typing `/tasks`. Claude Code 2.1.361, released on January 6, 2027, added waiting loops and scheduled prompts to the agent map in VS Code. Each one comes with a button to stop it, so you can end a single waiting loop or a single scheduled prompt by finding it in the map and pressing its stop button. This addition was made for VS Code, and the agent map and `/tasks` are two names for reaching the same view.